The setup component of the tunnel stack can create the certificates for a Claude Enterprise MCP tunnel, and the standard certificate lifetimes assume that it does. In that case the server certificate, which identifies your proxy to Anthropic, lasts 90 days, and the certificate authority (CA) that signs it lasts 5 years. The standard upkeep steps rest on the same assumption. If you use your own certificates, the upkeep differs.